The path in depends on where an organization stands with Anthropic. Not yet approved? It applies first, because only eligible organizations qualify. Already given access by the Anthropic account team? Nothing needs accepting. Otherwise, someone holding the Organization Admin role in the Claude Console accepts the terms on the organization's behalf. That acceptance is what grants access on Claude Platform to the beta called Enterprise Frontier Safeguards (EFS).